**The agents of the Feature Development Plugin**

The Feature Development Plugin, in Anthropic's claude-plugins-official repository, includes three agents. Each is triggered automatically in one phase of the `/feature-dev` workflow, and each can also be invoked manually.

| Agent | Automatic trigger | Manual use |
|---|---|---|
| `code-explorer` | Phase 2 | When exploring code |
| `code-architect` | Phase 4 | For architecture design |
| `code-reviewer` | Phase 6 | After writing code |